If you know only Slack's IDs for a channel or workspace and need the matching `slch_` or `slws_` Claude Tag ID in Terraform, pass `find_one_by` to the data source. When the question is which settings are in effect once inheritance is applied, and the stored values alone won't answer it, set `include_inherited = true`. Both arguments belong to the Anthropic provider's single-item data sources, `anthropic_beta_claude_tag_slack_channel` and `anthropic_beta_claude_tag_slack_workspace`, which use the beta Claude Tag API available only to Claude Enterprise organizations.